Thomson Reuters rebuilt legal research around agents that CTO Joel Hron described as tuned for "not just search and not just retrieval, but citation validation and verification." The aim is to let professionals review, verify and apply their own judgment. In Anthropic's July 8, 2026 article, Hron said research that "would take dozens of hours" now arrives "in a matter of minutes," giving professionals a starting point that they evaluate and refine.